**People keep saying "the token" when they explain GitHub Actions federation with Claude, and I'm lost. How many tokens are there?**

There are two, issued by different parties. The first is an identity token, a signed JSON Web Token (JWT) that any GitHub Actions workflow run can request from GitHub's hosted issuer at `https://token.actions.githubusercontent.com`. Its claims describe the run, such as the repository and the trigger.

The second is an Anthropic access token, which is short-lived. Workload Identity Federation (WIF) is the mechanism that links them: your workflow exchanges the GitHub JWT for the Anthropic access token. When the CI job then sends requests to the Claude API, the credential it uses is the Anthropic access token. GitHub's token is the input to the exchange.